**One `except` clause for both network trouble and error responses from Claude. Which class? (Python)**

Use `anthropic.APIError`. The Anthropic Python SDK raises a subclass of it in two situations: when it can't connect to the API, and when the API answers with an error response, meaning a 4xx or 5xx status. Catching the shared parent class therefore covers both:

```python
import anthropic

client = anthropic.Anthropic()

try:
    message = client.messages.create(
        max_tokens=1024,
        messages=[{"role": "user", "content": "Hello, Claude"}],
        model="claude-opus-5-6",
    )
except anthropic.APIError as err:
    print("Claude API request failed:", err)
```

When you later want to treat the two cases differently, `APIConnectionError` is the class for failures to reach the API, and `APIStatusError` is the class for error responses.